**Why would the same HTTP 401 give me exit 2 from `axt-verify` one time and exit 1 another?**

The verifier for the Access Transparency transparency log (in beta) looks at where the refusal happens.

If the API rejects your Compliance Access Key with `401` or `403` before any checkpoint (the log's signed summary) has verified, `axt-verify` exits `2`, a usage or configuration error. Check the key in `ANTHROPIC_COMPLIANCE_ACCESS_KEY`.

If the Activity Feed served you an event and the inclusion proof for that event is refused with `400`, `401`, or `403`, the exit status is `1`, a verification failure. Handle that one as a security finding rather than a transient error: keep the state file and the output, and report it to your Anthropic account representative or Anthropic support.